A farmers' market texts its vendors a conditions alert, and the Python job behind it expects one lookup from Claude per request: never zero, never two.

Claude Opus 5 (`claude-opus-5`) supports forced tool use, so the Claude API can guarantee this. Set the `tool_choice` type to `any` and turn off parallel tool use inside the same object, and Claude calls exactly one tool.

```python
client = Anthropic()

response = client.messages.create(
    model="claude-opus-5",
    max_tokens=1024,
    tools=[{
        "name": "get_weather",
        "description": "Get the current weather in a given location",
        "input_schema": {
            "type": "object",
            "properties": {"location": {"type": "string"}},
            "required": ["location"],
        },
    }],
    tool_choice={"type": "any", "disable_parallel_tool_use": True},
    messages=[{"role": "user", "content": "Check conditions for the market in Madison, WI."}],
)
```

The model matters here. Models that lack forced tool use reject the `any` type with a 400 error; on those, use the `auto` type with the same flag, which allows at most one call.